**Four beliefs about the Anthropic Java SDK that turn out to be wrong**

*"Any SDK update moves my requests to the newest Claude API version."* Each request to the Claude API uses an API version, and the Java SDK ties that version to its own major version number. Requests use the API version that was current when the installed major version was released. Reaching a newer API version means upgrading to a new major release.

*"API version `2026-10-21` arrived with 3.27.0."* It came earlier in the same major line. Version 3.0.0 was the first release of the Java SDK to send requests with `2026-10-21`.

*"`Model` is a Java `enum`."* Constants such as `Model.CLAUDE_OPUS_5` resemble enum members, but `Model`, `AnthropicBeta` and similar types are open classes. A plain `enum` is not trivially forward compatible: if the API began responding with a new value, the SDK could throw a runtime exception. The open classes also offer an `of(String)` factory method that takes any string.

*"A Java client library should use data classes and checked exceptions."* The SDK leaves out both on purpose. Adding a field to a data class is not backwards compatible, so each new field would be a breaking change. Checked exceptions are verbose to handle and encourage error handling at a level of abstraction where nothing can be done about the error. Because of the function coloring problem, they are also tedious to propagate and work poorly with lambdas.